Daniel leads a small mobile team and wants to build an internal guide from the requests his colleagues send to Claude Code. His log backend shows an entry and a length for each request, yet the wording itself never appears.

Nothing is broken. Claude Code's OpenTelemetry event `claude_code.user_prompt` has a `prompt` attribute for the prompt content, and that attribute is redacted by default. Setting `OTEL_LOG_USER_PROMPTS=1` includes the text:

```bash
export CLAUDE_CODE_ENABLE_TELEMETRY=1
export OTEL_LOGS_EXPORTER=otlp
export OTEL_LOG_USER_PROMPTS=1
claude
```

The variable has a side effect Daniel should know about. While `OTEL_LOG_ASSISTANT_RESPONSES` is unset, `OTEL_LOG_USER_PROMPTS` also controls whether Claude's response text is exported. Adding `OTEL_LOG_ASSISTANT_RESPONSES=0` keeps responses redacted while prompts are logged.